A new team lead at a game studio inherits a Slack channel with Claude in it. She asks what can be configured for the channel and who wins when the channel and a broader level disagree.

The `anthropic_beta_claude_tag_slack_channel` data source in the Anthropic Terraform provider (public beta) exposes six read-only `settings` for a Claude Tag channel: `enabled`, `environment_id`, `guest_policy`, `instructions`, `model` and `reply_mode`. Values can be set at the channel or at settings levels above it.

For four of them, the nearest settings level that sets the value decides: `enabled` (whether Claude is on), `environment_id`, `guest_policy` and `model`. If her channel stores its own `enabled` value, that value holds in the channel. If it stores none, the next nearest level that sets one decides. The other two work differently: `instructions` are joined across levels, and `reply_mode` is stored only by a channel.